Only a small share of a veterinary researcher's reads matched the reference genome in his gene expression study of horse samples, and he cannot tell whether the data or the settings are to blame.

Anthropic's bio-research plugin, in the knowledge-work-plugins repository, includes the nextflow-development skill, whose troubleshooting reference lists three checks for a low alignment rate in an nf-core RNA-seq run. The first is to verify that the genome matches the species, so he confirms the run was not pointed at a genome for a different animal. The second is to check the FastQC quality reports for adapter contamination. The third is to try a different aligner, with HISAT2 as the reference's example:

```bash
--aligner hisat2
```

The first two checks concern his inputs, while the third changes the software that does the alignment.